Jonas wants his company, rather than whichever app starts Claude Code, to decide which models, API providers, and plugin marketplaces are available. He assumed that turning on all the locks settled it.

The five `allowManaged*Only` locks don't cover these lists. On a fleet with `parentSettingsBehavior: "merge"`, a host app can pass parent settings at launch, and Claude Code honors three parent-supplied keys whenever the winning managed source, the one Claude Code selects, doesn't set them:

- `availableModels`, the model list
- `allowedProviders`, the API provider allowlist, on Claude Code v2.1.285 or later
- `strictKnownMarketplaces`, the plugin marketplace allowlist, on Claude Code v2.1.282 or later

For each thing his fleet restricts, Jonas sets the matching key in the winning managed source. If he also sets `managedSourcesBehavior` to `"merge"`, he checks which source's value applies for each kind of key.